The Cortellis CMC Intelligence MCP, a Model Context Protocol connector that links Claude to Clarivate's regulatory content on chemistry, manufacturing and controls (CMC), covers two stages of regulatory requirements: those that apply before a drug is approved and those that apply after approval. Its scope takes in two kinds of drug product, small molecule drugs and biologics.